**Sharing a /controls-package skill**

A custom Claude Cowork skill such as `/controls-package` carries a team's standards for controls documentation: the columns of its risk and control matrix (RCM), its control-ID scheme and its narrative voice. The skill can be shared with teammates. Once it is, every process owner produces the same package, and internal audit sees one consistent format across the cycle.